Anthropic's Global-MMLU scores for Claude Fable 5.2, Claude Opus 5.6, Claude Sonnet 5.6 and Claude Haiku 5.5 share one configuration: adaptive thinking with the effort level set to `max`. Global-MMLU is a multilingual extension of the MMLU test set. Two kinds of question are left out of the scoring, those that safety classifiers blocked and those that went unanswered. For any single score in the table, the excluded share is at most 1.7 percent of the questions.